# Three places to register a plugin marketplace in Claude Desktop on 3P

A plugin marketplace is a catalog file, `marketplace.json`, that lists Claude plugins. An organization hosts it in a git repository or over HTTPS, and an administrator then registers it with Claude Desktop on 3P. The registration happens in whichever place the organization already manages its configuration, and there are three such places.

**MDM or a bootstrap server.** The administrator adds an entry to the `allowedPluginMarketplaces` setting, which holds an array with one object per marketplace.

**The Enterprise Admin Console.** Starting from **Organization settings**, the administrator opens the **Plugins** page listed under **Desktop 3P**. The **Plugin marketplaces** area has an **Add** button. After the entry is filled in, **Save changes** stores it.

**The in-app configuration window.** Its **Plugins** section has an **Add marketplace** button with four starting points: **Blank**, **GitHub repo**, **Git URL**, and **Marketplace URL**. This form validates the entry and exports the encoded JSON, so the administrator doesn't have to write the encoded value by hand.

Whichever route is used, users see the same result. The marketplace gets a section of its own on the **Plugins** page in Claude Desktop, under the label **Managed by your organization**.

The managed marketplace also takes precedence over a copy that a user added earlier. When a user-added marketplace has the same `repo`, the same `url`, or the same `name`, the organization's marketplace replaces it. For example, if an engineer had already added `acme-corp/claude-plugins` and IT then configures an entry with that `repo`, the managed one takes the place of the engineer's.